The `multiagent` block in Claude Managed Agents (beta) is part of the agent definition, so it is supplied when the agent is created. Starting the session comes afterwards and refers to that agent by ID. In the Python SDK call below, `agent` is the coordinator created with the block and `env` is an existing environment. The call also passes `async_tools` and a `budget`, whose amount is in cents ("2500" is $25.00).

```python
session = client.beta.sessions.create(
    agent=agent.id, environment_id=env.id, async_tools={"type": "enabled"},
    budget={"type": "limit", "max_list_cost": {"amount": "2500", "currency": "USD"}},
)
```